**I've been cranking Sonnet 5.5 up to Max effort for most jobs. Am I right that I'm probably not saving much over Opus at that point?**

Yes. According to Anthropic's November 12, 2026 guidance, the cost per task of Claude Sonnet 5.5 gets close to that of Claude Opus 5.5 at higher effort settings, where the model thinks longer and costs more. Anthropic suggests that anyone pushing Sonnet to Extra high or Max effort consider switching to Opus 5.5. Sonnet 5.5's advantage lies in well-scoped tasks with a clear brief, where Anthropic says it is faster and cheaper than Opus 5.5. Its examples are turning finished notes into a polished document and building a deck from a slide template.